Hana produces online conferences, and her developer must manage the incoming streams for the company's Zoom-based video app. He also needs to see which ones belong to a given session.

The Zoom Video SDK API calls these stream ingestions. The Zoom plugin's Video SDK API reference files them under the Sessions tag, although most have their own top-level path:

```
GET    /videosdk/stream_ingestions
POST   /videosdk/stream_ingestions
GET    /videosdk/stream_ingestions/{streamId}
PATCH  /videosdk/stream_ingestions/{streamId}
DELETE /videosdk/stream_ingestions/{streamId}
GET    /videosdk/sessions/{sessionId}/stream_ingestions
```

GET and POST on `/videosdk/stream_ingestions` list and create them. Adding a `streamId` addresses one ingestion, which GET reads, PATCH updates and DELETE deletes. The last call, operation `Listsessionstreamingingestions`, lists the streaming ingestions for one session, and GET is the only method listed on that path. The developer therefore creates and edits on the top-level paths and uses the session path for the per-session view.